**Shared cloud hosts and proxy-held secrets**

Other customers operate endpoints on the same cloud domains you use. Anyone can own a bucket behind the exact host `storage.googleapis.com`, and an AWS-wide wildcard matches API Gateway and S3 website hosts that belong to other AWS customers. A secret permitted to reach such hosts can therefore arrive at endpoints you don't run. In Claude Code's self-hosted Agent Proxy, the response is to trim each secrets file entry's `allowed_hosts` list to only the hosts that the entry requires.